A line lead wants to know whether her line hit its target yesterday. The plant's production counts arrived, but the scheduling system's export, which holds the targets, was never set up.

The morning report from the `daily-production-report` skill, part of Anthropic's Claude for Manufacturing plugin, normally shows output against plan by line, cell and product, with variances. That comparison depends on a planning export. Without one, output against plan cannot be computed.

For that situation the skill gives Claude a two-part instruction: report actual output, and say plan comparison was unavailable. The line lead sees what her line produced, plus a statement that it could not be compared with the plan. To get variances, the plant needs to supply the planning export.